The Claude for Legal artifact gallery is a set of interactive tools, called artifacts, that Anthropic announced for specific legal tasks. Its changelog entry lists six of them together by name: Cite check, Jurisdiction survey matrix, Matter board, Playbook deviation board, Regulatory horizon scan, and Tabular review. Two of the six have names ending in "board," namely Matter board and Playbook deviation board.